**Q: Our company network uses a TLS proxy. Do I need extra certificate setup for Claude Code? And can I make it ignore the system certificates?**

Claude Code 2.1.101 (April 10, 2026) began trusting the operating system's CA (certificate authority) certificate store by default. The purpose was for enterprise TLS proxies to work without extra setup, since Claude Code trusts the certificates held in the OS store.

To leave the OS store out and use only the CAs bundled with Claude Code, set `CLAUDE_CODE_CERT_STORE` to `bundled`:

```bash
export CLAUDE_CODE_CERT_STORE=bundled
```

With that value, a proxy certificate that exists only in the OS store isn't among the CAs in use.